**The `memory_store_id` path parameter**

`memory_store_id` is the only path parameter of the Claude API's beta Delete a Memory Store endpoint, `DELETE /v1/memory_stores/{memory_store_id}`. It is a string that identifies which memory store to delete, and its value has the form `memstore_...`. The store that it names is deleted with all its memories and memory versions, and that deletion cannot be reversed.